A screenwriting tool runs overnight batch jobs for script coverage and daytime agent sessions for rewrites. Its developer has two workspaces in one project and wonders what determines where each new item lands.

On Claude Models on Google Cloud (Anthropic managed), the workspace ID set for the request decides it. Files, skills, batches, Claude Managed Agents sessions, and other workspace resources belong to the workspace whose ID the request carried. Each workspace has its own ID beginning with `wrkspc_`, such as `wrkspc_01AbCdEf23GhIj`.

The ID is part of the base URL, so no `anthropic-workspace-id` header is sent:

```text
https://claude.googleapis.com/v1/projects/{project}/locations/global/workspaces/{workspace}/invoke
```

With the beta SDK client, the developer can give the overnight job and the daytime service different values of `ANTHROPIC_GOOGLE_CLOUD_WORKSPACE_ID`. This sorts the resources by owner. It does not restrict access, because IAM roles apply to every workspace in the project.